**Design note: one role per purpose in the EFS storage stack**

When Enterprise Frontier Safeguards (EFS) on Claude Platform uses a customer-held Amazon S3 bucket, Anthropic reaches it through several narrow IAM roles. The CloudFormation template creates seven, named `anthropic-efs-${RoleDigest}-<purpose>`, where `RoleDigest` is a 20-character value tied to one organization id, user profile ID and bucket name. Among the suffixes are `-ingest` for writing, `-read` for reading, `-maintenance`, `-media-erasure` for erasing media, and `-verify` for the Claude Console's "Test setup" and later checks.

Three of these roles both touch retained data and use the encryption key:

| Role | Folders (each also under `safeguards-data/`) | Object access | KMS |
|---|---|---|---|
| ingest | `slab/`, `media/` | put, abort multipart upload, list upload parts | `kms:GenerateDataKey`, `kms:Decrypt` |
| read | `slab/`, `media/`, `slab-manifest/` | get objects and versions, list objects and versions | `kms:Decrypt` |
| maintenance | `slab/`, `media/`, `slab-manifest/` | read, write, soft-delete | `kms:GenerateDataKey`, `kms:Decrypt` |

The writer cannot fetch or delete what it stores, because ingest lacks get and delete grants. The reader holds `s3:GetObject`, `s3:GetObjectVersion`, `s3:ListBucket` and `s3:ListBucketVersions`, and cannot write. Maintenance deletes with `s3:DeleteObject`, a soft delete, and never removes an object version. It additionally reads inventory reports and the bucket configuration.

All three KMS grants share a limit. Each has a `kms:ViaService` condition set to `s3.${AWS::Region}.${AWS::URLSuffix}`, which means that these roles can use the bucket's key only by way of S3.